To find out which quickstart names are valid for Claude Managed Agents onboarding, look at the template files and drop their extensions. Each remaining stem, `deep-researcher` for example, can follow `/claude-api managed-agents-onboard` to onboard from that template instead of running the interview. The templates are stored inside the `claude-api` skill, in the directory `shared/managed-agents-quickstarts/`.